A developer who needs the binding requirements of the Model Context Protocol (MCP) should consult the current specification and its changelog instead of a finalized proposal. One proposal kept only as history is "Decouple Request Payload from RPC Methods Definition", created 2025-08-08, which shows the design at the moment of acceptance and leaves out anything the protocol changed afterward. That proposal, now Final, is SEP-1319.